Having a toolless reviewer check the spreadsheet analyst's numbers takes two changes in the assistant-ui × Claude Managed Agents quickstart. One is a roster:

```
multiagent: { type: "coordinator", agents: [...] }
```

The other is a rendering branch. Although `session.thread_created` and `agent.thread_message_sent/received` are already delivered on the stream when a handoff happens, the reducer that turns events into chat messages ignores them at present. The quickstart's CLAUDE.md suggests this extension under the name multiagent red-team pass.